**Q: I assumed a custom role overrides the company-wide model settings in Claude Enterprise. Can I disable a model for the org and then give it to one role?**

No. Claude Enterprise sets model access and effort limits (caps on computation per response) at two levels, organization and custom role, and the organization setting is the ceiling. A custom role can't grant a model that's disabled for the organization, and it can't allow an effort level above the organization's cap for that model. Roles pick a subset of what the organization has enabled. When the feature first becomes available, every model is enabled and set to its highest effort level at both levels, so members notice no change until someone adjusts the settings.